# Decision guide: a failed IP allowlist replacement in the Claude API

The Claude API's beta organization IP Allowlist API changes an organization's list of IP ranges through the Replace IP Allowlist endpoint, POST `/v1/organizations/ip_allowlist`. That call swaps in a new list in one atomic write, removes any ranges the request leaves out, and does not turn enforcement on or off. When it returns HTTP 403 or 409, the `error_code` value in the error decides the next step.

**Is the code `ip_allowlist_changes_disabled`, with HTTP status 403?**
Anthropic sets this organization's IP allowlist. Only Anthropic support can change the list, so the change has to go to them.

**Is the code `ip_allowlist_busy`, with HTTP status 409?**
Other changes to the organization were in progress when the request arrived. The write saved nothing. Repeat the request.

**Is the code `ip_allowlist_version_mismatch`, with HTTP status 409?**
The allowlist has changed since `ip_ranges_version` was read, and the write saved nothing. Read the list again. The endpoint that retrieves it is Get IP Allowlist, GET `/v1/organizations/ip_allowlist`, which also reports whether the list is enforced.

The status alone does not settle the question, because two of these errors share 409 and have different fixes. One asks for a repeat of the request, the other for a fresh read of the list. The 403 differs from both: the caller cannot make the change at all, and it belongs with Anthropic support.